A logistics coordinator at a regional distributor keeps shipment records in folders on her laptop and tracks carrier conversations in her work apps. She wonders whether an AI system exists that can open those files itself and carry a job through several steps while she does other things.

Claude Cowork fits that description. It is a version of Claude that reads and writes files on the user's computer, uses the user's connected work apps, and runs multi-step tasks on the user's behalf. For the coordinator, all three abilities matter. Claude Cowork can read the records saved on her machine and write new files there, it can use the work apps she has connected, and it can take on a task made of several steps and run it for her.